Screening job candidates with HR questions, drafting tailored marketing emails for prospective customers and following up with investors look like three separate jobs, yet one personalized-outreach agent can do all of them. Every additional use makes it better at writing messages suited to their context. Anthropic uses this example in "Building AI agents for startups" to show what a multi-purpose agent capability, one serving several needs at once, looks like in practice.